# Two engineers discuss the cost of a model-graded Claude eval

*Priya and Tomás are wiring a judge model into an eval that uses the `/claude-api build-eval` results layout.*

**Priya:** The judge returns a score and a sentence of reasoning. Where do those go in `results.jsonl`?

**Tomás:** The score goes in `grade`, which can be a bool, a number, or a `{metric_id: number}` dict. The sentence goes in an optional sibling, `explanation: {metric_id: str}`, which exists for judge rubrics.

**Priya:** I was about to add a `cost_usd` calculation to the runner too.

**Tomás:** Leave it out. The runner computes no cost. `cost_usd` is derived later from each row's `model` × `usage`, plus `judge_model` × `judge_usage` when the row has them. That way a model swap can't drag an old rate along.

**Priya:** Are the judge fields worth the trouble?

**Tomás:** Without them, as much as half of what a model-graded eval really costs stays hidden.

**Priya:** Our judge isn't in the full viewer's built-in price table.

**Tomás:** Then add `prices: {model_id: {in, out}}` to `.claude/hillclimb/<flow>/_state.json`. When working out cost with the recipe, remember that cache writes are priced at 1.25× the input price.

**Priya:** For `model`, I can reuse the constant from our config.

**Tomás:** Read it from the API response. If it differs from what we requested by more than documented alias-to-snapshot resolution, fail the attempt loudly. A provider fallback or capacity reroute would mean we compared the wrong thing.

**Priya:** Does that check catch every substitution?

**Tomás:** No. A silent fallback might not show in any response field, so we also compare our totals with the provider's usage or billing records wherever those are available.